GrowthBook Skills, according to its Claude marketplace listing, connects directly to the GrowthBook REST API so that users can manage feature flags and experiments without leaving their editor. The listing names six kinds of work that the plugin covers: flag creation, targeting, rollouts, experiment design, dependency auditing and stale flag cleanup. All of them are driven through natural-language commands.